Reaching an internal database, registry or service from a Claude Code session, without opening that system to the public internet, is possible when the session itself executes within the organization's network. Anthropic calls this advantage network access and presents it as a reason to use self-hosted environments, the Claude Code option for running sessions on an organization's own infrastructure.